**One booking step at a time, or none at all**

A travel app written by Joaquín gives Claude tools for holding a seat and charging a card. He wrote a queue that throws away extra tool requests whenever several arrive together. For the final trip summary he wants no tool requests whatsoever.

These are two separate controls in the Anthropic TypeScript SDK, and they shipped months apart. Version 0.28.0 (2024-10-04) added support for disabling parallel tool use, where parallel means several tool calls at once. Version 0.39.0 (2025-02-28) added support for disabling tool calls.

The first control suits the seat and payment steps, and the second suits the summary. If Joaquín's lockfile shows a version from 0.28.0 through 0.38.0, he has only the first. Upgrading to 0.39.0 or later covers both releases.